**Claude Haiku 4.5, Sonnet 5, Opus 4.8, and older: read by all, reading only each other**

Claude Haiku 4.5, Claude Sonnet 5, Claude Opus 4.8, and the earlier Opus, Sonnet, and Haiku models form one group for thinking block compatibility. A thinking block is reasoning that Claude returned on a previous turn. Every Claude model can read blocks that this group wrote. As destinations, though, the group's members read only one another's blocks, so thinking from a model such as Claude Opus 5 or Claude Fable 5.1 is dropped on them.